**Q: I thought setting up single sign-on for our Claude Team plan would remove email login, but my coworkers still see "Continue with email." Did the setup fail?**

Seeing that option is expected when single sign-on (SSO) is set up but not required. In that state, users of Claude or Claude Console can pick either "Continue with SSO" or "Continue with email." Requiring SSO is a separate choice made after setup.

Once SSO is required, users must log in with "Continue with SSO." To get there on your Team plan, turn on **Require SSO for Claude** in the **Authentication** section of the **Organization and access** page; Console has its own **Require SSO for Console** toggle. Confirm beforehand that everyone is assigned to the Anthropic app in your Identity Provider, or they may be unable to log in.